The siege skill of the math-proof plugin for Claude Code assigns sub-agent types by a fixed rule. Judge steps use `math-proof-judge`. Round waves, meaning the batches of workers launched together in a round, and their re-runs use `math-proof-worker` in rounds before ESC_ROUND. From round ESC_ROUND onward, including that round itself, they use `math-proof-worker-deep`. The round number alone settles the choice, and the orchestrating session's own view of how the attempt is going plays no part in it.